An admin on a Claude Team plan who is troubleshooting Google Workspace logins can rule out one explanation, because Team plans have no SCIM provisioning and therefore no SCIM-provisioned email for the login email to disagree with. Admins of Claude Enterprise plans and of Console organizations using SCIM provisioning should keep it in mind, since their provisioning and their SAML single sign-on (SSO) can send different addresses. That disagreement is the Google Workspace SSO/SCIM email mismatch.